**Q: If I reopen an old Sonnet 4.6 chat in Claude and keep typing, which model answers? And did my scheduled tasks all get moved over for me?**

On the Free, Pro, Max, and Ultra plans, where Claude Sonnet 4.6 left the model selector, an existing Sonnet 4.6 chat moves to Claude Sonnet 5.5 or to your default model when you continue it. This has been the case as of December 8, 2026. Don't count on it for everything, though. Some chats, tasks, and scheduled tasks do not switch automatically, and for that reason Anthropic recommends that you choose Sonnet 5.5 yourself in each one. You remain free to switch to a different model at any time.